`hiring-review` is a skill in the Employment Legal plugin for Claude that reviews an offer letter and any restrictive covenants, with a jurisdiction check included. The substantive rules named in its marketplace description are covenant enforceability, pay transparency, salary-history limits and exemption criteria. It is one of the skills through which the plugin examines hires.